When Claude Code ignores a repository's `AGENTS.md` and `/config` shows no option for choosing instruction files, `AGENTS.md` support is unavailable in that session. Check whether the version is older than v2.1.277, whether the built-in plugin that reads `AGENTS.md` was turned off through `/plugin`, or whether you just upgraded from v2.1.276 or earlier, which in some cases delays support until the following session. Such sessions load only `CLAUDE.md` files and hide **Project instructions**. A `CLAUDE.md` containing the import line `@AGENTS.md` gets the content to Claude regardless.